A help-desk technician at a logistics firm opens the diagnostic report on a laptop running a recent Claude Desktop on 3P (third-party) release. The configuration he deployed says `allowedEgressHosts`, yet the report lists `coworkEgressAllowedHosts`, and he suspects an old profile is still lingering. The mismatch is expected, because the diagnostic report shows the earlier names of six renamed keys.

Which name a device understands depends on its version. Claude Desktop before 19.28495.0 needs the earlier `cowork...` names, for example `coworkEgressAllowedHosts` in place of `allowedEgressHosts`, or `coworkVmDiskSizeGB` in place of `workspaceVmDiskSizeGB`. Later versions read both the earlier and the newer name. The earlier names have no end date, so the technician faces no deadline to rename anything, and a fleet with mixed versions can keep using the `cowork...` spellings everywhere.